Network policies are what stand around each Claude Managed Agents (beta) sandbox pod on your Kubernetes cluster, and they can vanish while the pods stay up. To avoid that during teardown of the `cma-sandboxes` chart, the dispatcher must be stopped and the sandboxes deleted beforehand, in the sequence given under Removal in the chart's install guide on GitHub. The command that causes the problem when used alone is `helm uninstall`.